`/doctor [prompt-audit [path]]` is a Claude Code skill that runs a setup checkup. It diagnoses problems with your installation, settings, extensions, and `CLAUDE.md`, then proposes fixes, which Claude applies after you confirm. Its alias is `/checkup`. The `prompt-audit` subcommand audits your instructions instead of running the checkup, accepts an optional path, and requires Claude Code v2.1.283 or later.

```
/doctor
/doctor prompt-audit
```